**Will an IAM action check cover this Claude Console page? (Claude Platform on AWS)**

No IAM action check covers Usage, Cost, Logs, Spend limits, or HIPAA compliance on Claude Platform on AWS, because their requests go straight to Anthropic. Rate limits, Agents overview, and Compliance also go direct, apart from the **Request higher limits** button, the list of agents, and the **Compliance API** toggle. Checks do cover Webhooks, Memory stores, Credential vaults, Environments, Sessions, Batches, Skills, Files, and Encryption keys. Agents is covered without its **Observability** tab, and Workspaces without spend limits. The deciding factor is whether data passes through the AWS gateway.